The `scope` field of a `BetaAPIKey` object shows where a Claude API key belongs. For a key that belongs to a Workspace, it has this shape:

```json
{"type": "workspace", "workspace_id": "wrkspc_..."}
```

The `workspace_id` is the Workspace's real ID, even when that Workspace is the organization's default one. `BetaAPIKey` is the object returned by the beta organization endpoint Disable API Key.